**Q: Can I call Asana's task list endpoint with just an assignee to get everything assigned to one person?**

Not with the assignee alone. According to the endpoint reference in the asana-api skill of anthropics/claude-tag-plugins, `GET /tasks` in the Asana REST API requires one of four scopes: `project`, `tag`, `section`, or `assignee` together with `workspace`. For one person's tasks, send both `assignee` and `workspace`. The endpoint optionally takes `completed_since`, `modified_since` and `opt_fields`, the last of which requests fields beyond the compact record. The skill also has a script, `scripts/asana_tasks.sh`, that drives this endpoint.